**Signeasy in the Claude marketplace**

Signeasy is a plugin offered in the Claude marketplace at claude.com/marketplace/plugins/signeasy, under the line "Track contract status, activity, and signers." A user asks in natural language about the status of a contract, recent activity or signer progress, where signer progress means how far the people who must sign have got.

The marketplace listing describes two kinds of visibility. At the level of contracts, it says the plugin shows which ones need the user's action, which are waiting on others and which have been completed. At the level of people, it says the plugin shows who has signed and who is still pending. The purpose it gives is to let users stay on top of contract workflows without switching tools.

Behind these abilities is a set of 24 tools, each named with the prefix `signeasy_`. Together they cover signature requests, contracts, documents, templates, workspaces and account information.

Six of the 24 concern signing status. Three of those are named as lists, one per state: `signeasy_list_pending`, `signeasy_list_signed` and `signeasy_list_expired`. Two more split pending work by whose turn it is, namely `signeasy_pending_for_me` and `signeasy_pending_for_others`, a pair whose names echo the distinction between contracts that need the user's action and contracts that are waiting on others. The sixth is `signeasy_get_pending_details`.